When only certain kinds of spend limit are wanted, List Spend Limits in the Claude API (`GET /v1/organizations/spend_limits`, beta header value `spend-limit-reads-2026-09-26`) can filter by what the limits apply to. The seven kinds are `workspace`, `user`, `usage_tier`, `seat_tier`, `rbac_group`, `organization_service` and `organization`. Asking for a kind that does not apply to the calling organization produces HTTP status 400. The filter is the optional array query parameter `scope_type[]`, capped at 100 items, and a request without it gets limits of every scope type.